A full-stack freelancer wants the chat panel in the Deal Desk workshop app to show what the agent has already done and keep updating as it works. That is TODO 5 of this Claude Managed Agents workshop, in `app/api/stream/[id]/route.ts`, where the browser's chat panel opens an `EventSource`. She combines two calls: `client.beta.sessions.events.list()` for history and `.stream()` for live events. The order is specific. She opens the live tail first, backfills from history, writes `READY`, and then tails. She only writes this loop, because `lib/sse.ts` handles the SSE protocol and deduplication. Tabs for each sub-agent's thread, with their own per-thread streams, appear once this works. Those streams have the same shape, visible in `stream/[id]/thread/[threadId]`.